The head of a small software company has three requests on her desk: marketing wants more visitors to become customers, sales wants to compare countries, and product needs to plan the next sprint. Anthropic's October 2024 examples for the analysis tool, the Claude.ai feature that let Claude write and run JavaScript, covered each one. Marketers could upload customer interactions across the full funnel, and Claude would surface opportunities to improve conversions. Sales teams could upload global sales data and receive country-specific performance analysis. Product managers could upload customer engagement data, and Claude would help inform sprint planning and development priorities. These were Anthropic's illustrations of how teams might use the tool, which Anthropic said on November 5, 2025 was being replaced by code execution.